**Questions and answers on allowed values and defaults in Canopy's schemas**

These answers concern the Zod schemas in the Canopy build plan, a project management app specification in Anthropic's archived riv2025-long-horizon-coding-agent-demo repository.

*Which fixed value lists does `common.ts` define?* There are five enums. `IssueType` allows 'Epic', 'Story', 'Bug', 'Task' and 'Sub-task'. `Priority` allows 'Highest', 'High', 'Medium', 'Low' and 'Lowest'. `SprintStatus` allows 'future', 'active' and 'completed'. `StatusCategory` allows 'todo', 'in_progress' and 'done', and `UserRole` allows 'admin', 'member' and 'viewer'.

*What must a new issue include?* `CreateIssueSchema` requires a UUID `projectId`, a `type` from `IssueType` and a `summary` of 1 to 255 characters. Omitting `priority` yields 'Medium', and omitting `labels` or `components` yields an empty array. `storyPoints` is optional and bounded at 0.5 and 100, and the optional `timeEstimate` is an integer of 0 or more. `assigneeId`, `epicId`, `parentId`, `sprintId` and `dueDate` are optional too.

*What describes a board column?* `BoardColumnSchema` has `id`, `name`, `statusCategory` (a `StatusCategory` value) and `sortOrder`, plus an optional `color` and an optional non-negative integer `wipLimit`.

*How is the board itself set up?* In `BoardSchema`, `name` defaults to 'Board', `columns` holds the columns and `filterQuery` is optional. `swimlaneBy` accepts 'none', 'assignee', 'epic' or 'priority' and defaults to 'none'. Boards have no Create schema, and `UpdateBoardSchema` is its own object of optional fields.

*What paging values apply when none are sent?* `PaginationSchema` falls back to page 1, 50 items and descending order, and caps the limit at 100:

```typescript
export const PaginationSchema = z.object({
  page: z.number().int().min(1).default(1),
  limit: z.number().int().min(1).max(100).default(50),
  sortBy: z.string().optional(),
  sortOrder: z.enum(['asc', 'desc']).default('desc'),
});
```